**Architecture decision record: one model for a log-triage agent on three platforms**

**Context.** The agent searches logs, reads the result and chooses its next query, so it relies on interleaved thinking (Claude reasoning between tool calls). It has to run on Claude Models on Google Cloud (Google managed), Microsoft Foundry (hosted on Anthropic) and Microsoft Foundry (hosted on Azure), preferably with a single model.

**Candidates.** Through the Messages API, seven models have the feature Available on all three platforms:

- Claude Opus 5.5, Claude Opus 5 and Claude Opus 4.8
- Claude Sonnet 5.6, Claude Sonnet 5.5 and Claude Sonnet 5
- Claude Haiku 5.5

**Decision.** Use Claude Sonnet 5.6 through the Messages API.

**Rejected: Claude Opus 5.6.** Azure-hosted Foundry lists Claude Sonnet 5.6 as Available for interleaved thinking and omits Claude Opus 5.6. Within Foundry, that Opus model appears for the feature only when Anthropic is the host.

**Rejected: Managed Agents.** Interleaved thinking is listed for Managed Agents on Claude Models on Google Cloud (Anthropic managed). The team's deployment is the Google-managed variant, where the Messages API is the sole entry.

**Data-handling status, recorded for reference.** The status of interleaved thinking covers `/v1/messages`.

| Item | Status |
| --- | --- |
| HIPAA | Eligible |
| Zero data retention | Eligible; restrictions apply to Covered Models |

The second row means that interleaved thinking is open to workloads that need zero data retention on that endpoint, subject to the restrictions on Covered Models.